**Questions and answers: Claude and Voyage as documented in July 2024**

The answers below reflect the Claude documentation used by the Claude Cookbook guide "Retrieval augmented generation" (July 2, 2024). They concern older models and are historical.

*Which was the stronger model, Claude 3 Haiku or Claude Instant 1.2?*
Claude 3 Haiku was. It offered vision capabilities, and compared with Claude Instant 1.2 it was quicker, more performant, more intelligent and more up to date.

*How could a developer make Claude pick up from a partly written reply?*
The method depended on the API. Users of the Messages API gave the final message the assistant role, and the response continued from there. Users of the Text Completions API wrote the beginning of the response directly into the prompt as a pre-fill.

*Was it worth giving Claude a role for financial work?*
The documented comparison said so. Without a specific role the analysis was weaker, whereas a role in the system prompt yielded a financial analysis with more detail, more structure and more actionable content.

*How was a Voyage model deployed on AWS?*
Voyage AI supplied the embeddings in the guide, and its models could be deployed through AWS Marketplace in five steps:

1. Subscribe to the model on AWS Marketplace.
2. Select the model and agree to the terms.
3. Get the Product ARN for the region.
4. Create a JupyterLab space in SageMaker Studio.
5. Run Voyage's notebook to deploy the model with that ARN.